**Hi! Odd one. Claude used to answer in one of our Slack channels, then I applied a Terraform config that never mentions turning it off, and now it's silent. How?**

Never mentioning it can be the cause. `enabled` is one of the Claude Tag settings that Terraform clears when it's missing from a channel or workspace resource's `settings`. Suppose the channel stored `enabled` as `true` and the value it would inherit is `false`. The apply removed the stored `true`, the inherited `false` took over, and Claude went off.

Declare `enabled` as `true` in the resource's `settings` and apply again. A workspace resource follows the same rule: an omitted `enabled` clears a stored `true`, and Claude turns off if the inherited value is `false`. The Claude Tag API is a beta limited to Claude Enterprise organizations.